# Questions about auto-compaction in Claude Code

**What does the auto-compact window control?**
It is the amount of context a conversation can occupy before Claude Code compacts it. Claude Code caps it at the model's context window, so no method of setting it can push it past what the model holds.

**Do I need a particular plan for 1M context on Haiku 5.5?**
No. On the Anthropic API, Haiku 5.5 has the 1M token window on all plans. The per-token price rises for any Haiku 5.5 request whose prompt exceeds 100K tokens.

**When does a Haiku 5.5 session compact if I change nothing?**
Near 400K tokens, and later in some cases. For earlier compaction, give the model a smaller window, for example by running `/autocompact 200k` while Haiku 5.5 is selected.

**I saved a size to my claude.ai account with `/autocompact`. Why does my cloud scheduled task ignore it?**
Cloud scheduled tasks don't use the account's size, and neither do project threads or self-hosted sessions. Most other cloud sessions you start, such as from claude.ai/code, do use it, unless something overrides it: the repository's `.claude/settings.json`, for example, or `CLAUDE_CODE_AUTO_COMPACT_WINDOW` in the cloud environment.

**Claude Code says my `CLAUDE_CODE_AUTO_COMPACT_WINDOW` value `isn't a usable size, so Claude Code ignores it`. Which window applies?**
The session falls back to the one from the `--autocompact` flag, the `/autocompact` command or the `autoCompactWindow` setting, or to the default if you set none of those. Replace the value with a number like `200000`, or unset the variable, and the warning stops.